**Connect to Claude** is the recommended label for a button that sends your users from your product to your connector's listing in Claude's Connectors Directory. It belongs on the page that appears after sign-in. The button is needed because signing in to your product, even through signing in with Claude (a Claude Platform beta), leaves the person without your connector in Claude. Link it to the listing URL, replacing `SLUG` with your listing's slug:

```text
https://claude.ai/directory/connectors/SLUG
```